**Q: Checking something about the commercial-legal plugin: if I reject a playbook proposal or put it off, my practice profile stays untouched, right?**

Right. The `review-proposals` skill in the Commercial Counsel plugin (`commercial-legal`), part of Anthropic's anthropics/claude-for-legal repository, offers Reject and Defer among its options for each playbook update proposal. For either choice, the skill tells Claude to log the decision and not to modify the practice profile, which is the file `~/.claude/plugins/config/claude-for-legal/commercial-legal/CLAUDE.md`. A rejected or deferred proposal therefore produces a logged decision and no edit to the profile. Only the other two options, Accept and Edit, can lead to a change in that file.